In a thriller-writing app running on Claude Fable 5.2, the Ruby backend contains a hand-written retry: if the reply's `stop_reason` is `:refusal`, it builds a second request and sends it to a different model. The developer would rather not maintain that branch.

Server-side refusal fallbacks, a beta feature of the Claude API, move the retry to the server on providers that support it. Enabling them in the Anthropic Ruby SDK takes three things. The call is `client.beta.messages.create`. The beta header `server-side-fallback-2026-07-01` goes in `betas:`. The `fallbacks:` parameter takes an array of hashes naming a model, such as `[{model: "claude-opus-4-8"}]`.

```ruby
response = client.beta.messages.create(
  model: :"claude-fable-5-2",
  max_tokens: 16000,
  betas: ["server-side-fallback-2026-07-01"],
  fallbacks: [{model: "claude-opus-4-8"}],
  messages: [{ role: "user", content: scene_request }]
)
```

Fallbacks are opt-in, so a request sent without them still stops at a refusal.